When Claude Desktop on 3P (third-party) is connected to Azure AI Foundry, the base URL and the resource name each have a managed-configuration key. An administrator enters the base URL under `inferenceFoundryBaseUrl` and the resource name under `inferenceFoundryResource`. The shared prefix is `inferenceFoundry`, with no `Azure` in the key names. These two Connection settings carry the Admin Console badge, meaning that they work with that kind of deployment as well.